**Q: We've built a RAG service in Go that passes retrieved passages to Claude as search result blocks. Where is the switch for citations? I was hunting for it on `MessageNewParams`.**

The switch is on the search result block. With the Anthropic Go SDK for the Claude API, set the `Citations` field of `anthropic.SearchResultBlockParam` to an `anthropic.CitationsConfigParam` whose `Enabled` value is `anthropic.Bool(true)`:

```go
&anthropic.SearchResultBlockParam{
    Source:    "https://docs.example.com/auth",
    Title:     "Authentication",
    Content:   []anthropic.TextBlockParam{{Text: "Send the API key in the Authorization header."}},
    Citations: anthropic.CitationsConfigParam{Enabled: anthropic.Bool(true)},
}
```

Note that `Enabled` is written with the `anthropic.Bool` helper rather than a bare `true`. The response side uses the same field name for a different job: `Citations` on the request block is configuration, while `Citations` on each returned `TextBlock` carries the cited text.